**Getting plugin, personal, or symlinked skill guidance into reviews**

Guidance that lives in a plugin skill, a personal skill, a bundled skill, or some other file under `.claude/` can't be included directly in pull request reviews by Claude Code's Code Review. Copy the text into a file at the repository root next to `REVIEW.md` and include it with an `@` line, such as `@review-api.md`. Symbolic links are also a blocker: for a line like `@.claude/skills/api-review/SKILL.md`, neither the file nor a folder on its path may be a link, so commit a real copy as regular text.